Check effective settings is a tool that accompanies group-based Claude Code settings on Enterprise plans, the feature that gives each group of members its own server-managed configuration. It shows what a member would receive, and it can be used before the organization switches to group-based configurations. The starting place for setting up the feature is Claude Code managed settings.